Anthropic's Claude for Nonprofits page addresses safety under the heading "Safe for the people you serve." It lists four ways the offering helps a nonprofit keep the trust its community places in it: advanced permissions, no training on data by default, security compliance, and decisions that stay with the nonprofit's own team. The statement about training describes the default setting.